**Q: What happens in MCP when a Lead Maintainer steps down, or just can't carry on and never says so?**

Both cases start the succession process in SEP-2148, the Model Context Protocol's Contributor Ladder (created 2026-01-15). Succession begins on the departing Lead Maintainer's written notice. If they are unable to provide notice, it begins when the remaining Lead Maintainer(s) or the Core Maintainers determine that the person is unable to continue serving.

When at least one Lead Maintainer remains, those remaining appoint the successor, using a majority vote if there are several of them. They keep governing the project until the successor is appointed. A different procedure, run by the Core Maintainers, applies only when no Lead Maintainers remain.